Comparing one financial measure across two public companies over several quarters is a task that can be put to Claude as a plain-language request. The wording "compare AAPL and MSFT gross margins over the last 4 quarters" appears as a sample prompt in a Claude marketplace listing, next to a model-building example for NVDA. Both samples come from the listing for Kepler, a plugin for sourced financial analysis.